**Q: Our Claude Enterprise roles come from directory sync with group mappings. For admins who should get Owner access through a custom role, I map their IdP group to Owner, correct?**

No, map their identity provider (IdP) group to "Custom" rather than Owner. Owner access (beta) is a custom role permission that grants all of an Owner's admin permissions, and it applies only to users whose role is "Custom" and who are in a group assigned to that custom role.

Mapping the group to Owner gives them the built-in Owner role, which skips custom roles, so those roles would no longer govern their capabilities, connectors, and models. With SCIM directory sync and group mappings enabled, the sync owns each member's role, so the mapping is where to set it.